Teams that want Claude Tag to have custom skills in every channel of a workspace, or across all of Slack, should add them through a skills repository. The other route is narrower. It works only in threads that have a particular repository, which means that the repository is in a bundle applying to the channel and a user has named it in the first message. That thread-level route covers skills stored in the repository's `.claude/skills/` folder.